A developer who first builds an environment in the Claude Console and then scripts the same step through the API should not assume the defaults match. In Claude Managed Agents (beta), the Console form begins on **Limited** with no further access allowed. An API create request that says nothing about network access gets `unrestricted` mode for its cloud sandbox. The fix is to include the `networking` field explicitly in each create request.